**`__type` introspection in Linear's GraphQL API**

`__type(name:)` is the schema introspection query that reveals the fields of any type in the Linear GraphQL API. Introspection means asking the API to describe its own schema. The `linear-api` skill in Anthropic's claude-tag-plugins repository demonstrates it on `Issue`, requesting each field's `name` and its `type`, including the type's `name`, `kind` and the `name` of its `ofType`.

```graphql
{ __type(name: "Issue") { fields { name type { name kind ofType { name } } } } }
```